**`{ deny: reason }` from a Claude Code `settings.read` hook**

`{ deny: reason }` is how a mod's `settings.read` hook refuses a request for settings, and its effect depends on the reader. When Claude Code is reading (v2.1.304 or later), the session keeps the settings as they were merged before any hook answered, and the `reason` is written to the debug log. When a mod is reading, its call rejects with `<calling mod>: $.settings.read: <reason>`.

```javascript
on('settings.read', async () => {
  return { deny: 'Not allowed here.' }
})
```